**Q: Logged in as `org:admin` under an `ant` profile named `admin`. How does my SDK script get the token?**

Print it from the profile into `ANTHROPIC_AUTH_TOKEN`, which Anthropic's default SDK client and the `ant` CLI both read automatically:

```bash
unset ANTHROPIC_BASE_URL
export ANTHROPIC_AUTH_TOKEN=$(ant auth print-credentials --profile admin --access-token)
```

Do the `unset` first. If `ANTHROPIC_BASE_URL` names a proxy or gateway, that service gets your admin token. Leave `ANTHROPIC_API_KEY` unset in this shell too, since the SDK and CLI use the API key when both variables are set.

An interactive `org:admin` OAuth token is short-lived. When an Admin API call returns 401, run the `export` line again.